**When a passing check changes the prompt**

An automatic control's check passes, and a note says that its Failed or Accepted risk attestation is therefore not in effect. Clearing that attestation on claude.ai's Security posture page brings a confirmation that ignores which refusal you got: it warns that any comment saved (a "reason" for an accepted risk) will be deleted and that there is no undoing the clear. Outside this exception, a comment load failure makes the confirmation include "Clearing also deletes any comment that couldn't be loaded."